Three subtitle checks finish at the moment a film-festival programmer types, "Can we move the shorts to Saturday?" The scheduling app builds its next message chronologically, which would put the programmer's question first because it arrived first.

On the Claude Messages API, block type decides the order. The checks are async tool calls: each was answered earlier with `status: "running"`, and the outcomes now arrive as late results, meaning `tool_result` blocks that reuse each call's `tool_use_id`. As in every `user` message, all `tool_result` blocks come before any text. The message therefore contains the three late results, then the question about Saturday.

No sorting is needed among the results. The `tool_result` blocks can be in any order relative to each other, so the app can add them as they finished. If the message also answers a `wait` call, that answer belongs with the results, ahead of the text.